**Choosing between scroll, hover and `execute_js` in the browser-use-demo**

The browser tool in Anthropic's browser-use-demo, part of the anthropics/claude-quickstarts repository, lives in `browser_use_demo/tools/browser.py` and drives a browser through Playwright. Three of its capabilities suit different situations on a page.

**The content is outside the current viewport.** Scrolling is handled by the `_scroll` and `_scroll_to` methods. Since 10/14/25 they have returned a screenshot after the scroll, captured following a 0.5s stabilization delay. The model receives visual feedback of the new viewport, which is consistent with how the navigate action behaves.

**The content appears only under the cursor.** Tooltips, dropdown menus and hover states call for the `hover` action, added on 12/19/25. It moves the mouse cursor without clicking and is built on Playwright's `mouse.move()` API.

**The task needs code run inside the page.** The `execute_js` action, also added on 12/19/25, runs JavaScript in the page context through Playwright's `page.evaluate()` API. Its return value is the result of the last expression, so the value wanted should come last in the script.

**A caution about coordinates.** This implementation uses fixed 1920x1080 dimensions together with empirical coordinate correction. A comment placed in the tool's `options` property on 1/18/26 states this, and it directs users to the part of the computer use documentation titled "Handle coordinate scaling" for the recommended approach, which is client-side downscaling.